An internal auditor at a retail chain is looking at a trial balance with far more accounts than her team can test, and she needs a rule for deciding which ones belong in the review. The audit-support skill in Anthropic's finance plugin gives a definition for scoping, the first step of a SOX 404 assessment. An account is significant "if there is more than a remote likelihood that it could contain a misstatement that is material (individually or in aggregate)." The test combines likelihood, which must be more than remote, with materiality. The words "in aggregate" mean that misstatements are considered together as well as one at a time. The skill adds quantitative and qualitative factors for applying the definition, and it cautions that "significance" and "materiality" are context-specific concepts ultimately assessed by auditors.